**Q: My understanding is that Claude's server tools are always completely hands-off. Fair summary, or is there fine print?**

Mostly fair, with one exception. Server tools such as `web_search`, `web_fetch`, `code_execution` and `tool_search` run on Anthropic's infrastructure, and ordinarily you see their results directly without writing any execution code.

The exception concerns parallel tool calls, where one Claude response calls several tools at once. If Claude calls a server tool in the same group of parallel calls as one of your client tools (the kind your application runs), the rule that results arrive directly does not hold. An app that offers Claude `web_search` alongside its own `get_weather` function can meet this case, so its design should account for it.